**Starting with thirty people instead of three thousand**

A ferry operator's developer wants only the scheduling team's prompts to reach a new screening server. His plan is to list every other team as an exception, one by one.

Inference hooks, which send prompts and tool calls from a Claude Enterprise organization to its AI security server for a verdict, offer a direct route. Under **Who is inspected**, turn on **Limit by role**. The **Inspect** setting begins on **Everyone except excluded roles**, which suits leaving a few roles out. The other value, **Only selected roles**, is meant for trying the feature on part of the organization first, and it inspects only members set to **Custom roles** who hold a selected role.

An organization uses exclusions or selected roles, never both together. If he has already added exceptions, he must remove every excluded role before switching to **Only selected roles**.